**Question: If I interrupt a child thread that's waiting on my approval, does the model get a turn to react first?**

No, the model isn't sampled. In Claude Managed Agents (beta), a subagent's thread is blocked on `requires_action` while it waits for your client, for example for a tool confirmation or a custom tool result. A `user.interrupt` against it does two things. Each pending tool call is closed with an error tool result reading `"Tool execution was interrupted before completion. Please retry."`, and `session.thread_status_idle` is emitted again, this time with `stop_reason: end_turn`. The thread moves to that state directly.

This describes ordinary child threads in a multiagent session. A thread that belongs to a dynamic workflow run falls under separate interrupt rules for open runs.